The Claude Academy tutorial on the 4 Ds of AI fluency behavioral indicators is designed as a quick reference. It helps readers understand what each AI fluency behavior looks like, and it sets those behaviors alongside specific tactics that people can try in their day-to-day work. The behaviors it covers come from the Anthropic Education Report: The AI Fluency Index.